Suppose an API-design agent in Claude Managed Agents should ask its advisor, a stronger model available mid-turn through the `advisor` tool, only about decisions that are expensive to reverse. Those include identifier and idempotency schemes, pagination contracts, error semantics and versioning. Routine drafting should stay with the working model, and after a consultation it should act on the guidance and report what changed. These rules about when to consult are written as plain instructions. Under the `managed-agents-2026-04-01` beta, the place for them is the agent's system prompt, the `system` argument of `client.beta.agents.create` in the Python SDK.